"Amazon Bedrock" is the name that Claude Platform feature pages use, in their Availability section, for the `bedrock-mantle` endpoint of Claude in Amazon Bedrock. To check a feature whose support on `bedrock-mantle` is unclear, find it in the Features overview, open its page, and read what the Availability section says about Amazon Bedrock.